**How big is the machine behind a Claude Code cloud session?**

*I have a memory-hungry build and want to know whether it fits before I try.*

Cloud sessions in Anthropic-hosted environments run on a VM with these approximate resource ceilings:

* 4 vCPUs
* 16 GB of RAM
* 30 GB of disk

Treat the numbers as approximate, because they may change over time. Memory is the one to check for your case: the VM may stop tasks that need significantly more memory than the ceiling, and large build jobs and memory-intensive tests are typical examples. Compare your build's peak memory use with the 16 GB figure. If it needs much more, expect that the VM may stop it before it finishes.